**API key for `pdf-viewer`: where do I get one?**

There is nothing to get. The PDF Viewer plugin in Anthropic's knowledge-work-plugins GitHub repository works through `@modelcontextprotocol/server-pdf`, a local MCP (Model Context Protocol) server, and that server needs no API keys or authentication. It takes the place of a remote connector and runs on your own machine via `npx`, over local stdio (standard input and output). The plugin's actual requirements are Node.js 18 or later and, for remote PDFs such as those from arXiv or bioRxiv, internet access.